**Q: Where does the Receipts plugin for Claude Code get its data? Does it call out to a server for my usage history?**

A: It makes no network calls to gather the data. The Receipts plugin, which generates a personal Claude Code impact report, reads everything locally using file I/O and read-only `git`. Its data comes from your own session history, which is already on disk in the files matching this pattern:

```
~/.claude/projects/**/*.jsonl
```

Those `.jsonl` files under `~/.claude/projects` are the session transcripts that the report is built from. The `git` commands that Receipts runs alongside those file reads are read-only.